**How to pull QuickBooks aging data with the report-builder skill**

An aging report sorts unpaid balances into buckets by how overdue they are. The report-builder skill in Anthropic's small-business plugin gives Claude the following procedure for pulling one from QuickBooks.

1. **Never make an unconstrained call.** According to the skill's data sources reference, such a call fails on any real book. On a mid-size ledger the accounts receivable (AR) aging summary returns well over a hundred thousand characters, overflows the tool output limit and comes back as nothing usable. The reference describes this as the normal result for a business with a few hundred customers, not an edge case.

2. **Pass narrowing arguments.** Three of them matter. A top-N cap returns only the biggest balances, a minimum days-overdue threshold drops the current bucket entirely, and a minimum dollar threshold drops the long tail of small balances.

3. **Aim for the shape that fits.** The skill says "the twenty largest balances at least one day overdue" is the useful shape for a report and always fits. An owner who needs every line gets the detail report pulled per customer, rather than the whole book at once.

4. **Use the detail tool for accounts payable (AP).** Call `qbo_accounting_get_ap_aging_detail`, constrain it by `vendor_name` or `due_before`, and bucket the rows directly. The AP aging summary is never used, because a defect in that tool nets vendor credits into the buckets and reports negative overdue totals.

5. **Move on if QuickBooks fails.** After an empty response, a sync-in-progress state or an auth error, mark the affected metrics "n/a — QuickBooks unavailable" and continue with the other connectors. Do not retry in a loop, and do not ask the owner to reconnect mid-report.